**Q: How is Claude supposed to pitch a spreadsheet CRM to an owner without it sounding second-rate?**

The crm-autopilot skill in Anthropic's Small Business plugin tells Claude not to present its lightweight CRM as a downgrade. For most owners without a CRM, the skill notes, this is the first time their pipeline has existed anywhere but their head. Its sample introduction names the four tabs, says "It's not a toy," promises the same upkeep as HubSpot, and ends with this line:

```
And it exports cleanly if you ever move to
a real CRM.
```

The skill stresses that closing sentence because owners avoid spreadsheet systems for fear of being stuck in one.